**We're building an IDE-style coding helper on the Claude Agent SDK and like how Claude Code acts, but our team has its own coding standards. Do we have to rewrite the whole system prompt to add them?**

You don't. Select the `claude_code` preset, which is the Claude Code CLI's system prompt, and use its `append` option. Your instructions are placed after the preset, and nothing in the preset is removed, so the tool guidance and safety rules stay intact. That makes `append` the lowest-risk way to customize the prompt.

It suits exactly your case: a CLI or IDE-like coding tool, watched and steered by a human, that also needs product-specific rules such as coding standards, an output format or domain context. A full rewrite would mean a custom prompt string, and then replacing the tool guidance and safety instructions becomes your responsibility.